Moving from one page of RBAC Group members to the next is done with a token that the Claude API hands back. The caller reads `next_page` from the response just received and sends that string with the following request to `GET /v1/organizations/rbac_groups/{rbac_group_id}/members`. The query parameter that carries it is `page`, which is optional on List RBAC Group Members. Only Claude Enterprise organizations have the RBAC Groups API that this endpoint belongs to.